**curl example for Archive Service Account**

The Claude API's beta Archive Service Account endpoint can be called with curl as a POST that has no body, signaled by `Content-Length: 0`:

```bash
curl https://api.anthropic.com/v1/organizations/service_accounts/$SERVICE_ACCOUNT_ID/archive \
    -X POST \
    -H 'Content-Length: 0' \
    -H 'anthropic-version: 2026-10-21' \
    -H "Authorization: Bearer $ANTHROPIC_API_KEY"
```

Despite the variable name `ANTHROPIC_API_KEY`, the Bearer credential has to be an OAuth access token with the `org:admin` scope. An Admin API key in that variable is not accepted.